Priyanka maintains firmware for a line of industrial sensors, all written in C with a few C++ helpers. She works in Claude Code and wants it to have real language tooling for that codebase: knowledge of the code's structure, reports of errors and warnings, and consistent formatting.

The plugin that covers this is clangd-lsp. It supplies clangd, a language server for C and C++, to Claude Code, and its README lists three things it provides: code intelligence, diagnostics and formatting. Priyanka finds it in Anthropic's GitHub repository `anthropics/claude-plugins-official`, in the folder `plugins/clangd-lsp`. The `/plugins` directory there holds the plugins Anthropic develops and maintains itself. The repository also warns users to make sure they trust a plugin before installing, updating or using it. For background on clangd itself, the README links to clangd.llvm.org.